**Q: There's a two-day hole in our Claude API traces. Will re-enabling the export backfill it?**

No. While an OpenTelemetry destination is disabled, the Claude API drops the spans meant for it, and clicking **Enable** later doesn't send them. Spans from that period won't arrive.

The API disables a destination on its own in two situations. One is that every delivery fails for 24 hours. The other is that the endpoint replies with a `3xx` redirect, which the API doesn't follow. To learn why yours was turned off, hover over **Disabled** in the **Delivery** column of the Claude Console's OpenTelemetry settings page. If a redirect caused it, point the destination at the URL that the endpoint redirects to.